A design-systems lead at a fitness coaching company is building mockups that include a "Continue with Claude" button. She has been sampling colors from screenshots with an eyedropper tool and gets slightly different values on each try.

The Claude button, used with the Claude Platform OAuth beta for sign-in and Linked billing, has exact colors for its two versions:

| Part | Light button | Dark button |
| --- | --- | --- |
| Background | `#FFFFFF` | `#141413` |
| Text | `#141413` | `#FAF9F5` |
| Border | `#87867F` | `#73726C` |
| Background on hover | `#F5F4ED` | `#262624` |

The value `#141413` appears twice, as the light button's text and as the dark button's background. These colors may not be altered, so she records both sets as locked values and lets each screen use either the light or the dark button.